"Why did my chat start over?" asks Marcus, a solutions consultant rehearsing a demo. He had been talking to the head-of-research agent, finished the second setup step, and found a fresh conversation waiting.

The restart is deliberate. In Claude Managed Agents, resources attach when a session is created. Marcus's first conversation began in Act 1 of the research-desk workshop from Anthropic's cwc-workshops repository, before the desk had any shared memory. Clicking **Staff the desk** in Act 2 creates the memory store `desk-memory`, the desk's long-term knowledge, which sessions mount as a filesystem.

So the workshop restarts the head conversation at this point, and the next session can mount the new store as it is created. The agent is still the one Marcus greeted in Act 1, now at a new version. It is the conversation that begins again.